Reviewing Claude's writing and edits live on a Confluence page that sits open next to the chat is what the Atlassian interactive connector provides. Someone who needs a new Notion doc or database can have Claude create it, then keep building through conversation or make the edits personally while staying in Claude, using the Notion interactive connector. Both tools were on Anthropic's list of those available in Claude as of November 10, 2026.